Reusable material goes at the front of a prompt when the aim is caching on the Claude Messages API. Tool definitions, system instructions, background context and worked examples lead, a `cache_control` marker shows where they stop, and changing content follows. The layout matters because the cache stores prefixes, and Claude prompt caching forms them as a hierarchy: it starts with `tools`, adds `system`, and then adds `messages`, each level resting on the earlier ones. In this request the system block closes the reusable part:

```json
{
  "model": "claude-opus-5-6",
  "max_tokens": 1024,
  "system": [
    {
      "type": "text",
      "text": "<long instructions, context and examples>",
      "cache_control": { "type": "ephemeral" }
    }
  ],
  "messages": [{ "role": "user", "content": "Summarize chapter 4." }]
}
```